**`tool_input.file_path` is always absolute**

`tool_input.file_path` is the field that names the target file when a Claude Code `PreToolUse` hook fires for the `Write`, `Edit`, or `Read` tool. For these three file tools, its value is always an absolute path. Claude Code expands `~` and relative paths before hooks run. As a result, a hook that matches on paths can't be bypassed by using `~` or by spelling the same path in relative form.